**Q: Our stack uses the Claude Agent SDK in one app, hand-rolled history in another, and an MCP server for tools. What prep does each need for Claude Sonnet 5.6?**

The goal is append-only conversations, because Claude Sonnet 5.6 by default returns a 400 error when the system prompt, tools or earlier messages change ahead of a thinking block that you send back.

* **Agent SDK app:** When a product such as the Claude Agent SDK manages the history, you might have nothing to change.
* **Hand-rolled history:** Check the code for edits to earlier turns and replace each one. Instructions or tools, for example, can be changed without an edit.
* **MCP server:** If its tool list can change, pin the list.

Finish this work before switching, then test on Claude Sonnet 5.6 outside a batch.